A new hire maintaining an office supply reorder bot runs the team's script to link a Claude workspace to a Google Cloud Storage bucket. The bucket is activated and the IDs are right, yet the call fails with an unfamiliar code in `error.details.error_code`: `baa_confirmation_required`.

The request is an Admin API attach for Enterprise Frontier Safeguards (EFS, in beta), which can keep a workspace's Sealed Safety Data in a customer-owned bucket. This code appears when the Anthropic organization has a Business Associate Agreement (BAA).

The fix happens in the Claude Console: turn on EFS there and select the checkbox about protected health information. The failed request needs no cleanup, because it changed nothing unless its `message` lists changes that were saved.